A librarian helping to design a staff lookup tool notices two kinds of requests. Some colleagues describe a topic loosely in their own words, while others paste in an exact catalog code. She asks the developer whether one retrieval method can serve both groups.

The Claude Academy course "Claude with Amazon Bedrock" assigns these needs to two methods within a hybrid search for a RAG (retrieval-augmented generation) pipeline. Semantic search finds conceptually related content using embeddings, which suits the loosely worded topics. Lexical search finds exact keyword matches using classic text search, which suits the pasted codes.

Semantic search alone can miss exact matches because it focuses on meaning. The developer therefore builds both, using the BM25 algorithm for the lexical side, runs them in parallel on each question, and merges the results.